**The `mcp__<server name>__<tool name>` pattern**

`mcp__<server name>__<tool name>` is how the Claude Agent SDK names tools that come from a server registered in the `mcp_servers` option of `ClaudeAgentOptions`. The parts are joined by double underscores. In Python, a tool called `get_company_financials` on a server registered as `"research"` is listed under its full name:

```python
mcp_servers={"research": research_server},
allowed_tools=["mcp__research__get_company_financials"],
```

The same full name shows up in tool calls when the agent uses that tool.